Enterprise Frontier Safeguards (EFS) for customer traffic has Beta status on the Messages API on five platforms. They are the Claude API, Claude Models on Google Cloud (Anthropic managed), Amazon Bedrock (bedrock-runtime), Claude Platform on AWS, and Claude Models on Google Cloud (Google managed). The feature is for companies that serve Claude to their own customers, and it keeps eligible customers' safety data in a bucket that the company or customer holds. Supported models differ by platform, but the Beta status is common to all five.